**Any way to get Claude Code to run my MCP server's lookup tools in parallel?**

Annotate them as read-only. If a tool changes nothing, set `readOnlyHint` to `true` under `annotations` in its `tools/list` entry, and Claude Code runs that tool's calls in parallel with other read-only calls:

```json
{
  "annotations": {
    "readOnlyHint": true
  }
}
```

The same annotation also marks the tool as safe to call twice, so Claude Code can repeat a pending call to an HTTP server or claude.ai connector once, on a new connection, after a connection closes. Reserve it for tools that really change nothing. A tool that modifies something but is safe to call again with the same arguments takes `idempotentHint` instead.